Dashboards, historical data and visualizations ready for executives are what a team needs to measure the return on its Claude Code investment, and printing metrics to the console serves only for debugging. That is the position of "A quickstart to measuring the return on your Claude Code investment", in the anthropics/claude-code-monitoring-guide repository. The tool it names for real ROI measurement, and credits with those three capabilities, is Prometheus.